**HTTP 400 when editing a federation issuer**

One cause of an HTTP 400 response while changing an organization's registered OIDC identity provider in the Claude API is that the provider's record, the federation issuer, has been archived. Archived issuers accept no updates, whichever setting the request tries to change. Creating a new issuer takes the place of editing the old one. The endpoint that enforces this is Update Federation Issuer (beta), reached with `POST /v1/organizations/federation_issuers/{federation_issuer_id}`.